Running Claude on Azure infrastructure in a US data zone is possible, with Anthropic as the operator. What runs there is inference, the step in which a model processes a request and generates its output. Anthropic introduced this capability together with the general availability of Claude in Microsoft Foundry, the offering that lets Azure customers build production applications and enterprise agents with Claude.